**Debugging the Claude Office add-in on Office 2019/2021 perpetual**

Legacy perpetual Office 2019 or 2021 on Windows may host the Claude Office add-in in IE11/Trident rather than Chromium, and that engine has its own route to devtools. Have the add-in's task pane open, since nothing is listed otherwise; if you forgot, open it and refresh the list. The debug command in Anthropic's `claude-for-msft-365-install` plugin says to run the following from an admin PowerShell and then select the add-in's page:

```powershell
& "C:\Windows\SysWOW64\F12\IEChooser.exe"
```

The program this launches is IEChooser.